Two models share the work in a bicycle repair app: `claude-haiku-5-5` handles quick part lookups, and `claude-opus-5-6` takes longer diagnostics. The developer pastes manual excerpts into the prompt, asks for markers like "[2]", and parses them with a regular expression. She wants real source attribution without checking support model by model.

Search result content blocks on Claude Platform fit, because they are available on every model. A `search_result` block wraps retrieved text with a source and a title, and each citation carries those values. Both models can receive the same block in the Messages API:

```json
{
  "type": "search_result",
  "source": "https://example.com/manuals/derailleur",
  "title": "Rear Derailleur Adjustment",
  "content": [{ "type": "text", "text": "Turn the barrel adjuster a quarter turn at a time." }],
  "citations": { "enabled": true }
}
```

Citations are disabled by default, so `citations.enabled` has to be set to `true`. All search results in one request must share the same citation setting, since mixing settings results in an error.